**Q: I'm teaching a new course next term and still have to put it together. How does Anthropic say professors can use Claude for that?**

Anthropic says Claude helps university faculty build richer course materials faster, and that the work starts from the faculty member's own expertise rather than from a blank page. It names three uses. You can draft syllabi. You can design assignments that require original thinking. You can also work through where students are likely to get stuck before you are in the room with them. Faculty are among the groups covered by Claude for higher education, Anthropic's university-wide plan.